**`srt-win profile forget` and `forgetWindowsProfileRead()`**

`srt-win profile forget` and `forgetWindowsProfileRead({ srtWin })` remove the user-profile read grant of Anthropic Sandbox Runtime (srt) on Windows (alpha). They take the sandbox group's entry off every recorded path, leave each access list as it was, and remove the empty directories the grant created. `windows-uninstall` does the same, and `forgetWindowsProfileReadAsync()` performs the removal without blocking the event loop. While a sandbox session or command is running, nothing is removed and the call fails with `kept_grants_in_use`, naming the process. `srt-win profile status` shows what is recorded.